`@anthropic-ai/sdk`, at version 1.0 or later in the Chat SDK × Claude Managed Agents quickstart, supplies two pieces for token previews, which stream a message while it is being written. It sends the `event_deltas` query param, which the quickstart sets when opening the event stream:

```ts
event_deltas: ["agent.message"]
```

It also ships a helper named `accumulateManagedAgentsEvent`. Both fall under the standard `managed-agents-2026-04-01` beta header, which the SDK adds automatically.